# Questions and answers: auto mode and Claude Code subagents

**What does auto mode do?**
In Claude Code, auto mode is the permission mode with the config value `auto`. A background classifier reviews commands and protected-directory writes. It differs from `default`, which prompts you for permission, and from `acceptEdits`, which auto-accepts file edits and common filesystem commands for paths in the working directory or `additionalDirectories`.

**My session is in auto mode. Can a subagent choose a different mode through `permissionMode`?**
No. The subagent runs in auto mode too, and Claude Code ignores the field. The same override applies when the main conversation is in `acceptEdits` or `bypassPermissions`.

**Whose rules does the classifier apply to the subagent's tool calls?**
With the main conversation in auto mode, the classifier uses the main conversation's block and allow rules.

**Is anything checked after the subagent is done?**
Yes, when the main conversation is in auto mode and Claude launched the subagent with the Agent tool. Once the subagent finishes, the classifier reviews its work and its final report, and only then is the report delivered. This review does not run for an agent team teammate.

**Can a subagent use auto mode when the main conversation doesn't?**
It can when the main conversation is in `default` or `dontAsk` mode, because the subagent then runs in the mode it sets:

```yaml
---
name: api-developer
description: Implement API endpoints following team conventions
permissionMode: auto
---
```

**Why did a subagent with `permissionMode: auto` stay in the session's `default` mode?**
Auto mode may be unavailable to it. A settings file that sets `disableAutoMode` is one cause, and a subagent model without auto mode support is another. In such cases the subagent keeps the main conversation's permission mode.